**A skill changed after the host listed it**

An MCP server may update a skill after a host has fetched the listing, leaving the host with outdated SHA-256 digests that no longer match the files. The fix is to obtain a fresh entry and continue from its `resources` set of files and digests. This has a consequence: a user's content-bound approval was attached to the previous set, so the new one revokes it. SEP-2640, the Model Context Protocol Skills Extension proposal (created 2026-04-23, status Final), gives two methods for the refresh: `skills/get` for the one affected skill, or `skills/list` for the catalog.